A furniture restorer is about to discuss a damaged cabinet with a customer whose language she doesn't speak. Her phone is on the workbench, the two languages are set, and her finger is over the button. The customer has not yet been told what the phone will do.

One step comes first in Claude's live translation, the beta feature that shows and speaks translations on a shared phone. Before tapping "Start," the restorer should let the customer know two things: that AI is doing the translating, and that the conversation will be saved as text in her chats. After that, she puts the phone between them and taps "Start."

Live translation is available on Pro, Max, and Ultra plans, in Claude for iOS (iPhone only) and Claude for Android.